**Reading and replacing a Bundle's repositories in Claude Tag: two endpoints compared**

The Claude API's beta organization endpoints for Claude Tag include two operations on the GitHub repositories attached to a Bundle. A Bundle grants Claude access to repositories at one of two levels, write access or read-only access. Both operations use the same path and differ in HTTP method.

| | Get Bundle Repositories | Update Bundle Repositories |
|---|---|---|
| Method | `GET` | `POST` |
| Path | `/v1/organizations/claude_tag/bundles/{bundle_id}/repositories` | `/v1/organizations/claude_tag/bundles/{bundle_id}/repositories` |
| Purpose | Returns the repositories the Bundle grants Claude write or read-only access to | Replaces the repositories the Bundle grants Claude write or read-only access to |

The read identifies repositories by their current names. It omits two kinds of access: access to repositories that belong to a personal account, and access that Claude's GitHub App cannot use now.

Those omissions carry over into how the update behaves. Although the `POST` replaces repositories, it leaves alone any access that a read does not return. One exception applies. Adding `owner/*` removes access to a repository that Claude's GitHub App no longer reaches in that GitHub organization.

The update also has a limit on which Bundles it accepts. Some Bundles are managed in claude.ai, and an attempt to update one of them through this endpoint returns 400.